# Worked example: what a user hears from a Claude Code theme

Suppose a Claude Code mod passes `$.theme.set` a `sound` with an `ambience` (background sound) and three cues (short event sounds): `tool`, `done`, and `ask`. The session runs in the Claude Desktop app's Code tab on Claude Code v2.1.329 or later. The app starts every sound itself, because mods have no way to trigger one.

1. **The user selects the speaker button.** One cue confirms the change. The app checks `send`, `done`, `tool`, `compact`, `ask`, `error` in turn. This theme lacks `send`, so `done` plays. Picking a volume plays it again.
2. **The window has focus.** The ambience plays.
3. **Claude starts a tool call.** `cues.tool` sounds.
4. **A permission prompt appears.** `cues.ask` sounds, and until the user answers, it is the only sound that can play.
5. **The user switches to another window.** Without focus, only `cues.done` is allowed, so they still hear Claude finish the turn. Clicking in the window restores the rest.
6. **The user dictates a message.** Ambience and cues stay silent until dictation ends, as they would during a voice call or a reply read aloud.
7. **The user stops a turn.** `cues.done` is skipped, which also happens when another message is queued.
8. **Ten minutes pass with no input.** The ambience pauses, then resumes at the next input.

Four cues went unused. Adding `cues.send` marks each message the user sends, and it would become the confirmation cue. `cues.compact` marks compaction of the conversation, `cues.error` marks a turn that ends in an error, and `cues.click` answers a click on background not covered by a message, control, or panel.